**Q: Two acronyms keep coming up in our Claude latency review, TTLT and TTFT. Are they the same measurement under different names?**

They are different clocks with different stopping points. Time to last token (TTLT) runs until the full task is finished, and it counts every model call and every tool run along the way. Time to first output (TTFT) stops much earlier, when the first text or tool call appears after any thinking. Take a Claude API agent that calls a search tool and then writes a summary. Its TTFT ends when that first tool call shows up, while its TTLT ends only once the search has run and the summary is complete. `/claude-api latency-optimize` asks which of the two matters most for your application.